A team that wants to circulate deal updates over email or Slack can get an optional Markdown summary, but the main deliverable is an Excel workbook. It holds the weekly review summary, a master list of action items, per-deal milestone tracker tabs, and a pipeline overview giving each deal a single row. Step 5, Output, of the deal-tracker skill in Anthropic's anthropics/financial-services investment-banking plugin specifies these deliverables.